**"Model plan" in the feasibility report**

The "Model plan" in the feasibility report of Anthropic's Claude Code Migration Kit recommends model tiers by blast radius, meaning how far a role's errors spread:

- Rulebook authorship and amendments: the largest available model, since it is one-time work and every error replicates into every translated file.
- Skeptic reviewers: largest or mid tier, by gap complexity.
- High-volume translation implementers: mid or small tier.
- Fixers: mid tier, because the compiler is the real referee.

The tiering is set out in `prompts/00-feasibility.md`.